Setup repairs for a Claude Enterprise MCP tunnel include two actions: running setup again and revoking an unused certificate authority (CA). The CA signs the server certificate that identifies your proxy to Anthropic. A tunnel can hold 2 CAs, and every CA certificate that isn't revoked counts toward that maximum, including an expired one. Revoking an unused CA therefore removes it from the count.